**Three inputs for `quickdesign spy add`, compared**

The QuickDesign CLI command `quickdesign spy add` registers a brand in the Spy Brands ad library. It takes exactly one input identifying the brand's Facebook page, and the QuickDesign skill ranks the three accepted forms.

| Rank | Input | What QuickDesign's backend (the BFF) does | Risk |
|---|---|---|---|
| 1 | Numeric page ID, such as `258418472728406` | Goes straight to the Meta API with no Playwright probe | Most reliable form |
| 2 | Page URL: `https://facebook.com/<slug>`, `fb.com/<slug>`, `m.facebook.com/...` | Runs a Playwright Ad Library probe to turn the slug (the page's URL handle) into a numeric ID | Fails for about 10-20% of slugs, by the skill's estimate |
| 3 | Meta Ad Library URL with `view_all_page_id=<id>` | Passes it to the `extractPageId()` parser | To be avoided for now |

Slug resolution breaks in cases such as a renamed page, a geo-restricted page, or a brand with a non-obvious URL handle. The Ad Library URL has a different problem. `extractPageId()` does not cleanly pull `view_all_page_id` out of query strings, and full URLs have been observed to create garbage brand entries whose slug is the URL itself. The workaround is to extract the `view_all_page_id=...` value manually and give the CLI only that number.

The same parameter is how a user can obtain the top-ranked input. Open https://www.facebook.com/ads/library/, search for the brand, click it to reach its ad library page, and copy the value after `view_all_page_id=` in the URL. For `?...&view_all_page_id=155577444523958`, the ID is `155577444523958`. The skill puts this lookup at about 15 seconds and calls it the most reliable fallback.